Paying for a medium- or high-effort eval run on a Claude model tier that already met the required score at low effort buys nothing for a cost search. Should the run pass, it is still dearer than the low-effort result; should it fail, it is out anyway. The logic rests on price alone, so it survives cases where more effort does not steadily yield more quality. In the model × effort cost walk, skipping these runs is the row-drop.